**Speed, quality, price and evidence in one view**

To pick a Claude API setup after an eval-based latency search, a user needs to see how fast each candidate is at the chosen percentile, what it scores on quality, what a task costs, and how many full passes support those figures. If a second wait is being tracked, that appears too. The candidates shown are both results, anything tied with them, and the current setup as baseline. Laid side by side, they form the comparison delivered at the hand-over of a measured latency search.